**Briefing: What the Hookify Plugin Contains**

**Purpose.** Hookify, found in the "Claude settings" category of the Claude marketplace, gives users a way to define their own behavioral guardrails for Claude. The guardrails are rules stored in simple markdown files, and no code has to be written. The plugin is made up of a skill, commands, an agent and hooks.

**Skill.** The writing-hookify-rules skill applies when a user asks to create, write or add a hookify rule or to configure hookify. It also applies when the user needs guidance on rule syntax and patterns.

**Commands.** There are four:

- `/hookify` creates hooks to prevent unwanted behaviors.
- `/list` lists all configured hookify rules. Running `/hookify:list` shows the active rules.
- `/configure` enables or disables rules interactively and is run as `/hookify:configure`.
- `/help` provides help with the plugin.

**Agent.** The conversation-analyzer agent reads conversation transcripts in search of behaviors worth preventing with hooks. It is typically triggered when, among other cases, `/hookify` is invoked without arguments.

**Hooks.** A hook runs at a set point in an interaction with Claude. Hookify includes four of them:

| Hook | When it runs |
|---|---|
| UserPromptSubmit | When a prompt is submitted |
| PreToolUse | Before a tool call |
| PostToolUse | After a tool call |
| Stop | When Claude finishes responding |